**Being asked twice about the same command**

A technical writer, Nadia, said yes to a shell command that regenerates her documentation site. After Claude Code restarted, the transcript showed `This call was not run.` She is tempted to open another terminal and run the command by hand.

She doesn't need that workaround. Claude Code skipped the command because it could not confirm that the shell was back in the directory where she approved it. Claude receives the message as the command's result, and its ending spells out the recovery:

```text
The shell's directory is <directory>. If the command still makes sense, cd to the directory it was meant for and make the call again; it may need approval again.
```

Nadia's part is to let Claude continue. If Claude Code asks her to approve the command again, she answers the prompt.